**Reporting what your tools did after a turn that paused**

After running the client tool calls from a turn that paused and resumed, an application has to hand the outcomes to Claude. If it ran four calls, it sends four results, all in a new `user` message. The resumption token isn't part of this request, although the feature remains switched on through `"resumption": {"type": "enabled"}`. Under the Claude API's Resumable Messages beta, each of those results is a `tool_result`.